Before a competitive landscape deck is finished, it has to be checked against what the user asked for, against the numbers in the source files, for clean slide layout, and for sound content. Those four areas, named prompt fidelity, data consistency, layout and content, make up the quality checklist at the end of the competitive-analysis skill. That skill ships in the Market Researcher agent plugin of anthropics/financial-services, Anthropic's GitHub repository of reference agents and skills for financial-services workflows.